**I wrote a cleanup job that archives every worker thread once `workflow_run.status_ended` arrives. Good practice?**

You can drop that job. In Claude Managed Agents (beta), the server archives the threads of a workflow run, each one no later than the end of its run, so they're already handled when that final event arrives. It may archive a thread earlier, once the thread has returned its result or the run has finished with it. A thread that is still running or waiting on your client at that moment gets stopped first.

Archiving doesn't remove a thread from the thread list. It stays there with status `terminated`.